When something in Evernote lands in the trash, it can be restored from a connected AI tool. The same connection can retitle a note, update its body, start a new note in the appropriate notebook, or retrieve a note in full with its tags and attachments. These abilities sit under the heading "Read, write, and edit real notes" in the Claude marketplace listing for the Evernote plugin, which describes them as features of the Evernote MCP server.